A field operations coordinator at a utility company keeps switching between a chat with Claude and a mapping application. He asks a question about service areas, copies the answer elsewhere, builds a map by hand, then comes back with a follow-up. He would like the whole loop to stay in one place.

The CARTO MCP Server, which CARTO offers through its listing in the Claude marketplace, is built for this. With it, Claude can do four kinds of work: run spatial analyses, create and edit maps, build and run analytical workflows, and display interactive maps directly in the conversation. The last capability removes the copying step, since the map appears where he asked the question. He can ask Claude to analyze the service areas, have it make a map of the result, and then ask for edits to that map in the same chat.